**Q: Does eligibility for Claude Opus 5.6 under Legacy ZDR apply to absolutely every request our organization makes? Part of our team works under the Cyber Verification Program.**

Not necessarily. Being eligible to use Claude Opus 5.6 under Legacy ZDR, Anthropic's legacy zero data retention arrangement, might not extend to requests you make under the Cyber Verification Program. That program has its own rules for Legacy ZDR, so read them before assuming that your team's program requests are covered. Claude Opus 5.6 is a Covered Model, a designation that requires 30-day data retention unless your organization qualifies to use the model with zero data retention. Treat your general eligibility and the Cyber Verification Program's rules as two separate things to check.